**Q: I put a `hostPattern` source in `extraKnownMarketplaces` and Claude Code says `Unsupported marketplace source type`. Which types actually work in that setting?**

Six marketplace source types load from `extraKnownMarketplaces`: `url`, `github`, `git`, `file`, `directory`, and `settings`. The types `skills-dir`, `hostPattern`, and `pathPattern` fail there with the message you saw. They take effect in the administrator policy lists, `strictKnownMarketplaces` (allowlist) and `blockedMarketplaces` (blocklist). An `npm` source also fails to load, with a different message: `NPM marketplace sources not yet implemented`.

The CLI won't create these for you either. `claude plugin marketplace add` never produces `npm`, `settings`, `skills-dir`, `hostPattern`, or `pathPattern` sources, so of that group only a hand-written `settings` source loads a marketplace.